**How to prepare a self-assessment with /performance-review**

These steps use the `performance-review` skill from the human-resources plugin in Anthropic's anthropics/knowledge-work-plugins repository.

1. Choose the self-assessment mode. The command also offers `manager [employee]` for a manager's review of one person and `calibration` for a calibration prep document, and if you leave the mode out, the skill has Claude ask which kind of review you need.

```
/performance-review self-assessment
```

2. Under Key Accomplishments, list your top 3-5 accomplishments for the period. Give each one a situation, your contribution and the impact as a measurable result.
3. In the Goals Review table, mark every goal from the last period as Met, Exceeded or Missed, and add the evidence for that status.
4. Describe Growth Areas, such as new skills, expanded scope or leadership moments, and then Challenges: what was hard and what you would do differently.
5. Write Goals for Next Period that are specific and measurable.
6. Finish with Feedback for Manager, which asks how your manager can better support you.

If a project tracker is connected (the skill's placeholder for it is `~~project tracker`), the skill directs Claude to pull completed work and contributions for the review period and to reference specific tickets and project milestones as evidence.

The skill's tips on feedback call for specifics. By its standard, "Great job" isn't feedback, while its example "You reduced deploy time 40% by implementing the new CI pipeline" is. The same tips treat positive and constructive feedback as both essential, and say that neither should be a surprise.